**How to set up and declare a `save_note` tool with the Anthropic Python SDK**

These steps follow the Claude Cookbook recipe on Pydantic and tool use (April 12, 2024).

1. Install the libraries and create the Claude API client.

```python
%pip install anthropic pydantic 'pydantic[email]'

from anthropic import Anthropic
from pydantic import BaseModel, EmailStr, Field

client = Anthropic()
MODEL_NAME = "claude-opus-5-5"
```

2. Describe the tool. A tool definition is a dictionary with `name`, `description` and `input_schema`, kept in a `tools` list. The schema is an object with `type`, `properties` and `required`. The per-property descriptions are omitted here for brevity.

```python
tools = [
    {
        "name": "save_note",
        "description": "A tool that saves a note with the author and metadata.",
        "input_schema": {
            "type": "object",
            "properties": {
                "note": {"type": "string"},
                "author": {
                    "type": "object",
                    "properties": {
                        "name": {"type": "string"},
                        "email": {"type": "string", "format": "email"},
                    },
                    "required": ["name", "email"],
                },
                "priority": {"type": "integer", "minimum": 1, "maximum": 5, "default": 3},
                "is_public": {"type": "boolean", "default": False},
            },
            "required": ["note", "author"],
        },
    }
]
```

At the top level only `note` and `author` are mandatory, and the nested `author` needs both a name and an email. Priority ranges from 1 to 5 with a default of 3, and `is_public` defaults to False.

3. Write the function. A client-side tool executes in your own code. The recipe's version is a dummy that prints a message and stores nothing, so you must implement it if notes are to be kept.

```python
def save_note(note: str, author: dict, priority: int = 3, is_public: bool = False) -> None:
    print("Note saved successfully!")
```

4. Offer the tool to Claude by passing the list with the request, where `user_message` is the user's text.

```python
messages = [{"role": "user", "content": user_message}]
message = client.messages.create(
    model=MODEL_NAME, max_tokens=4096, tools=tools, messages=messages
)
```